`previous_fix_held`, a field that `ncr-writeup` writes in the claude-for-manufacturing plugin's quality register record, is null when there is no prior record or no searchable history. The Quality Register page renders that null in one of two ways, *no prior fix on record* or *history not searchable*, and picks between them from the row's `recurrence` value. A null in this field is never read as held.